**Model Context Protocol (MCP) in the Claude Agent SDK**

The Model Context Protocol, abbreviated MCP, is an open standard for connecting AI agents to external tools and data sources. An agent built on the Claude Agent SDK uses MCP to reach systems outside itself. It can query databases, integrate with APIs like Slack and GitHub, and connect to other services. The developer configures MCP servers for the agent and does not have to write custom tool implementations for those connections.